The operations lead for a call-center summarization product is drafting a runbook and needs to state how soon the team hears that its encryption key was disabled, and how soon it hears that things are back.

For organization webhooks (beta, Claude API), timing depends on traffic. Assuming each workspace that uses the customer-managed key gets about one Messages API request a minute, the usual figures are these. `external_key.failed` arrives within 30 minutes of someone disabling the key or removing Anthropic's access to it. `external_key.recovered` arrives about 30 minutes after the key works again.

Quieter workspaces make both events slower, so the runbook shouldn't promise those times for an overnight lull. It should also note that requests might still succeed when `external_key.failed` arrives, since they can succeed for up to 1 hour after a key stops working.